An error message that quotes Claude's input is a client-side tool result like any other, so a URL inside the quote can become fetchable through Claude Platform's web fetch tool. Listing just your code runner, such as `run_code`, in an `"except"` filter leaves this path open for all other client tools. To shut it for all of them, stop counting client-side results altogether: inside the tool's `url_sources` parameter, set `client_tool_results` to `{"type": "none"}`.